**Q: Do I have to write my own job to replace MCP OAuth tokens in a Claude API vault whenever they expire?**

Not if you have a refresh token. When you create an `mcp_oauth` credential with the beta endpoint `POST /v1/vaults/{vault_id}/credentials`, add the optional `refresh` object, and the API gets a new access token when the current one expires. The object has four required fields:

- `client_id`, up to 1024 characters, which can't be changed after the credential is created
- `refresh_token`, up to 8192 characters
- `token_endpoint`, the URL used to refresh, up to 2047 characters
- `token_endpoint_auth`, which says how the client authenticates there

```json
{
  "auth": {
    "type": "mcp_oauth",
    "access_token": "YOUR_ACCESS_TOKEN",
    "mcp_server_url": "https://mcp.example.com",
    "refresh": {
      "client_id": "YOUR_CLIENT_ID",
      "refresh_token": "YOUR_REFRESH_TOKEN",
      "token_endpoint": "https://auth.example.com/token",
      "token_endpoint_auth": { "type": "none" }
    }
  }
}
```